Priya, a backend developer, pasted a long config dump into Claude Code and had Claude run a few shell commands. The next morning she wondered whether any of it still existed on her laptop now that the terminal was closed.

It does. The `~/.claude` directory holds more than the settings and instructions she wrote herself. Claude Code also stores data there as sessions run, and that data is plaintext. Whatever goes through a tool gets recorded in a transcript, the on-disk record of the conversation. That covers the contents of files Claude read, the output of the commands it ran, and text she pasted in. Her config dump and the command results are therefore readable in that record. On Windows, the directory to check is `%USERPROFILE%\.claude`.